An HTTP 403 error comes back from Google Cloud when a caller of Claude Models on Google Cloud (Anthropic managed) lacks the IAM permission required for the request. The permission check follows a check of the Google Cloud credentials, and it happens before the request is forwarded to Anthropic for validation. Both checks and the forwarding are performed, for every request, by Google Cloud's gateway at `claude.googleapis.com`.